One company ships both a math-olympiad solver and a simple blog-formatting agent, and finance asks for a single figure for how much the stronger model writes per consult.

No single figure covers both. With Claude's advisor tool (`advisor_20260301`, a Messages API beta), an executor such as Claude Sonnet 5.6 gets guidance from an advisor such as Claude Opus 5.6, and uncapped advice grows with difficulty. Anthropic's hard reasoning benchmark averaged about 4,200 to 5,900 output tokens, whereas lighter workloads typically see 1,400 to 1,800.

The benchmark also showed roughly 7x less output with `max_tokens` at 2048 on the tool definition and roughly 10x less at 1024. Those numbers help size the savings ratio and are not a universal baseline. For each product's forecast, read `output_tokens` on the `advisor_message` entries in `usage.iterations`.